The Baseline step in Anthropic's single-agent-loop-kit states that comparing agent designs requires one shared end-to-end eval set, and that ten good tasks is enough to start. A team's existing evals may fall short of that, either because there are none or because they test only a part of the system. In those cases the step builds the shared set together with the person running the kit.